A freelance developer has been hired to port a client's application and wants every Claude Code session in that repository to work from the same instructions. The Claude Code Migration Kit handles this during setup. He first clones the kit inside, or adjacent to, the repo being migrated:

```
git clone <kit> ./migration-kit
```

Next he copies or `@`-imports the kit's `CLAUDE.md` into the target repo's `CLAUDE.md`. That file is the operating manual that every session reads, so it has to be in place before the kit's six migration steps begin.

Installing the kit's skill is optional:

```
cp -r migration-kit/skill ~/.claude/skills/code-migration
```

If he installs it, he then replaces `[kit path]` inside the installed SKILL.md.